**SSH sessions in Claude Desktop: where managed settings are read**

SSH sessions run Claude Code on a remote machine while Claude Desktop serves as the interface. The session reads the managed settings file from the remote host, unless a higher-ranked source takes priority. Four keys are handled differently because Desktop itself reads them on the local machine: `sshConfigs`, `sshHostAllowlist`, `disableSshSavedPasswords` and `disableDesktopLocalSessions`.